Tomás is preparing a product launch and wants Claude's instructions ready for a public Slack channel before his colleagues bring Claude in. He also assumes that he must register by hand each channel where Claude already works.

The second job doesn't exist. With Claude Tag, which is Claude working in a team's Slack channels, a channel turns up by itself on the admin console's Channels tab once Claude Tag is added to it in Slack. It is listed as a scope, a place with its own settings page, beneath its workspace. Typing the channel's name or ID into the search field locates it.

For the launch channel, Tomás searches on the same tab and picks it from `Channels Claude isn’t in` in the results. That gives a public channel its page ahead of time, before Claude Tag has joined.